In a home-built scoreboard for a podcast-hosting platform's coding agent, jobs that the model declines are dropped from the total. Comparing that pass rate with Anthropic's output-cap benchmark (repository tasks under a per-turn token limit) would be uneven, because Anthropic counted safety refusals as failures.

Claude Opus 5.5 had two refused attempts in each 16,384-token run and one in each of its 64,000- and 128,000-token runs. Claude Fable 5.2 drew none at 16,384 or 64,000. At 128,000 it had one refusal, plus one attempt stopped by a safety monitor in the evaluation environment before finishing. Both count as failures in its 78.2% score. The stopped attempt's changes passed the tests, and leaving it out would give 78.8%. To line up with these figures, the scoreboard should keep refused jobs in the total and mark them failed.